Spotting a compliance issue before it turned into an incident, checking an alert against regulations, or seeing patterns across a whole project were all out of reach under the older way of handling site safety. Staff reacted after the fact, combing through video clips and dashboards, hand-assembling reports and giving briefings that were frequently generic. Anthropic's case study describes this as the state of things before Presien built /loop with Claude.